**Q: What's in the report from the Brand Voice discovery command, and what can I do with it afterward?**

The structured discovery report produced by `/brand-voice:discover-brand`, a command in Tribe AI's Brand Voice plugin for Claude Cowork, covers four things: sources, brand elements, conflicts and open questions. Once Claude has presented it, the command offers four ways to continue. You can generate guidelines, resolve the open questions, save the report, or expand the search. Generating guidelines is optional, and they are written to `.claude/brand-voice-guidelines.md` only after you explicitly approve saving.